Mei is a technical writer who noticed a confusing paragraph in the Model Context Protocol (MCP) docs. She asked an AI model to help her reword it, then edited the result herself. Most of the final text is hers, so she is unsure whether the help is worth mentioning.

She must mention it. A ground rule of the MCP project is that contributors disclose any AI assistance, and "any" includes partial help like hers.

The rest of her path is the usual one for someone outside the `modelcontextprotocol` GitHub organization, since only members can open pull requests on the specification repository. She raises the change, pushes a branch to a fork, with fixes to the versioned guides going in `docs/docs/draft/`, and asks a member or maintainer to open a pull request that credits her. Along with the change, she discloses that AI helped with the wording.